**From `response` to results: what's the core loop?**

I have a Python `Message` back from the Claude API with `computer_toolset_20260801` declared. My function `handle_computer_action(name, tool_input)` performs a single desktop action and returns its content. How do I connect the two?

**Answer:** Walk `response.content` in order, skip anything that isn't a computer call, and build one `ToolResultBlockParam` per remaining block:

```python
tool_results: list[ToolResultBlockParam] = []
for block in response.content:
    if block.type != "tool_use" or block.toolset_name != "computer":
        continue
    result: ToolResultBlockParam = {
        "type": "tool_result",
        "tool_use_id": block.id,
        "toolset_name": "computer",
    }
    result["content"] = handle_computer_action(block.name, block.input)
    tool_results.append(result)
```

The block's `name` is the member tool, such as `screenshot`. This version covers only the success path. Add a `try`/`except` that marks a failure with `is_error`, and after the first failure, answer the turn's later calls as not executed.